The K–2 default profile in the English language arts reference of Anthropic's `k12-lesson-differentiation` skill applies when there is no formative data about the below-level students. It states that phonics or decoding gaps are possible at these grades. Claude is given three instructions for this case: apply comprehension scaffolds as concurrent supports, include read-aloud permission as a teacher-side option, and check whether a foundational literacy flag, defined by rule R3.5 of the same reference, is warranted.